After switching a data pipeline builder to Claude Fable 5 at a higher effort setting, a developer watches one hard request run for many minutes and assumes that something has hung. Effort is the primary control for trading off intelligence, latency, and cost on this model.

The wait is consistent with normal behavior. Claude Fable 5 takes longer turns by default: individual requests on hard tasks can run for many minutes at higher effort settings, especially when the task requires gathering context, building, and self-verifying. Autonomous runs can extend for hours. This is one of the largest shifts that teams encounter when adjusting to Claude Fable 5. The developer should adjust client timeouts, streaming, and progress indicators to suit these durations. If a task completes but takes longer than necessary, reducing effort is the recommended adjustment.